A mobile developer thinks best while pacing around the room. She keeps sitting back down to type each instruction into her coding session in the Claude Desktop app, and she'd prefer to say it.

Claude Code, which is the **Code** tab in Claude Desktop, supports voice calls for this. If the prompt box shows the **Talk to Claude** button, whose icon is five vertical bars with the tallest in the middle, clicking it starts a call. Claude replies out loud and hands her requests on to the session.

She can't wander far from the computer, though. When Claude asks permission for an action or wants a plan approved, she has to respond on screen. Clicking **End call** hangs up. Voice calls are in public beta on Pro, Max, Ultra, and Team plans.